**Q: Color seems cosmetic, so I assume I can leave it out of my Claude Code plugin agent's frontmatter?**

That assumption is mistaken. The agent-development skill in Anthropic's plugin-dev toolkit marks `color` as a required field. It is the agent's visual identifier in the UI, and it takes one of six values: `blue`, `cyan`, `green`, `yellow`, `magenta` or `red`.

```yaml
color: blue
```

The skill offers two general pieces of advice for choosing. Different agents in the same plugin should have distinct colors, and similar types of agent should use consistent colors. The frontmatter field that the skill does mark as optional is `tools`, which restricts the agent to specific tools.